**Q: I run the same routine every quarter: pull the release, check my model, flag the misses. Do I have to rewrite the whole Claude Cowork prompt each time?**

You don't. A post-earnings model update is the same loop every quarter, so once a Claude Cowork conversation works, save it as a skill. The next earnings print then starts one click in.

First get a conversation that does what you want: pulling the release and transcript through the S&P Global connector, reading the model in your attached folder, flagging forecast misses and unsupported assumptions, and producing a brief with cell references for Claude for Excel. That working conversation is the one to save.